An agronomist-turned-developer runs a frost-warning assistant for orchards on Claude Platform on AWS. He set everything up by hand and keeps a checklist for recreating it. He wants to know how much of that checklist can become code.

The Anthropic Terraform provider manages these resources on Claude Platform on AWS, along with any data sources they have:

* `anthropic_workspace`, `anthropic_external_key` and `anthropic_telemetry_destination`
* `anthropic_beta_agent` and `anthropic_beta_environment`
* `anthropic_beta_vault` and `anthropic_beta_vault_credential`
* `anthropic_skill`
* `anthropic_beta_memory_store` and `anthropic_beta_memory`

Five more types work there: `anthropic_beta_skill`, `anthropic_beta_telemetry_destination`, `anthropic_beta_workspace`, `anthropic_compliance_settings` and the `anthropic_models` data source. Each `beta_` type calls a beta API.

His agent, its environment, vault, skills and memory can therefore all move into Terraform. The provider block sets `workspace_id` to a workspace that already exists before he runs `terraform plan`.